**Working with a folder outside the project**

Luis maintains a mobile app whose shared components live in a separate folder. He has been copying those files into the app's repository temporarily so that Claude Code can work with them.

Additional working directories remove the need for copies. Claude Code 1.0.18 (June 9, 2025) added the `--add-dir` CLI argument, which specifies them at launch:

```
claude --add-dir ../shared-components
```

Inside Claude Code, the `/add-dir` slash command takes a directory path as well. Version 1.0.42 (July 3, 2025) added tilde (`~`) expansion to that command, so Luis can write a path relative to his home folder instead of spelling it out in full:

```
/add-dir ~/code/shared-components
```

Tilde expansion in `/add-dir` needs 1.0.42 or later.